**Questions and Answers on How Pendo's Novus Supplies Feedback to Developers**

*What gap does Novus try to fill?*
Pendo's Chief AI Officer, Zain Lakhani, said product managers are now coding and shipping fast, and developers with AI coding tools are handling "four tickets at once." As a result, much code hits production without the user acceptance testing it used to get. In his words, "The velocity is there, but the feedback loop isn't keeping up." Novus, Pendo's product for detecting and fixing usability issues, is the company's answer.

*Does it add a gate before release?*
Lakhani said the approach is not to slow anyone down. Teams keep moving quickly, and Pendo looks at how users respond and tries to optimize within minutes after shipping.

*How does the agent know what users did?*
Novus runs on Claude Managed Agents. On every run over a customer's codebase, the agent receives MCP tools, its means of talking to the underlying Novus data. It studies click data, session replays and funnel metrics, and then goes through the code files between the funnel steps in search of fixes.

*Can a developer inspect the evidence directly?*
Yes. Everything in Novus is exposed as an audit trail. Someone working a ticket can ask Novus where rage clicks occurred, at what point a session replay went blank, or what a funnel is doing.

*What happens when the request comes from Claude Code?*
Calling Pendo's MCP from Claude Code causes Pendo to start a managed agent session in the background. That session carries out the research and sends back the results.

*Is that how most people use it?*
Among Pendo customers who use the MCP and skills, over 90% do so inside Claude Code, Lakhani said. Pendo also found skills really important, since without them a user is left guessing how to use the MCP effectively.